**Q: If I pull a tool while the model has just asked to use it, does the call still go through? Using `removeTools()` in TypeScript.**

No. `BetaToolRunner.removeTools()` in the Anthropic TypeScript SDK, part of the `inline-tools-2026-09-15` beta that you pass in `betas`, stops running the tool straight away. If the model already called it in the message you're handling, the tool isn't run and that call gets the same "not found" error result as a call to an unknown tool. Calls that have already started still finish.

You can pass the tool itself or its name:

```ts
runner.removeTools(queryDatabaseTool);
runner.removeTools('query_database');
```

Server tools, which the API runs, are different: removing one only tells the model.